**The producing account of a Claude Sonnet 5.5 thinking block**

The producing account is the one whose request generated a `thinking` block, the reasoning that Claude returns and a client later sends back in the history. For Claude Sonnet 5.5, only that account or an account linked to it can reuse the block. When any other account sends it, the block is dropped before the model sees it, and the request succeeds anyway. The restriction does not cover blocks from earlier models, such as Claude Sonnet 5.